# Lab Exercise: Predict What the Second Session Sees

This exercise uses Claude Managed Agents memory stores (public beta), which keep small text files across sessions. Two sessions, A and B, are created with the same Python SDK call and therefore share one writable store:

```python
session = client.beta.sessions.create(
    agent=agent.id,
    environment_id=environment.id,
    resources=[
        {
            "type": "memory_store",
            "memory_store_id": store.id,
            "access": "read_write",
            "instructions": "User preferences and project context. Check before starting any task.",
        }
    ],
)
```

Write down a prediction for each item before reading its answer.

**1. The agent in A wants to save a preference. What does it call?**
An ordinary file tool. The store is the directory `/mnt/memory/<store-name>/` in the container, and the available tools are `bash`, `read`, `write`, `edit`, `glob` and `grep`. No memory-specific tool exists.

**2. May the agent in A remove an outdated file?**
Yes. `"read_write"`, which is also the default, permits creating, editing and deleting files under the mount.

**3. Does a write by the agent leave a record?**
It is persisted to the store and produces a memory version, an immutable snapshot, just as a host-side `memories.update` call does.

**4. The environment is `self_hosted`. A has just written a file. Can B read it yet?**
Only after a sync. Self-hosted sandboxes work on a synced local copy instead of a live mount.

**5. Still self-hosted, A's local file conflicts with the store. Which side prevails?**
The store's side. Conflicts resolve in its favor.

Items 4 and 5 cannot be run on self-hosted environments on Claude Platform on AWS or Claude Models on Google Cloud (Anthropic managed), where memory stores are not available.